`read_only_roots` (`readOnlyRoots` / `ReadOnlyRoots` in other SDK languages) lists directories where the `write` and `edit` tools refuse to act in a self-hosted Claude Managed Agents sandbox. It works alongside `allowed_roots` (`allowedRoots` / `AllowedRoots`): `AgentToolContext` limits `read`, `write`, `edit`, `glob` and `grep` to the working directory plus the allowed roots. Both lists are a guardrail for those file tools alone. The `bash` tool is not constrained by either one.